# Account rules and extension rules in the Zoom Phone Inbound Blocked List

Zoom Phone's Inbound Blocked List APIs handle inbound block rules at two levels, the account and the individual extension. The granular OAuth scopes, meaning the scope strings listed for each endpoint, differ between the levels. This comparison follows `skills/oauth/references/granular-scopes.md` in the partner-built Zoom plugin of anthropics/knowledge-work-plugins.

| Operation | Account's rules | Extension's rules |
|---|---|---|
| Add | `phone:write:inbound_block_rule` | `phone:write:extension_inbound_block_rule` |
| List | `phone:read:list_inbound_block_rules` | `phone:read:list_extension_inbound_block_rules` |
| Update | `phone:update:inbound_block_rule` | none listed |
| Delete | `phone:delete:inbound_block_rule` | `phone:delete:extension_inbound_block_rule` |
| Forms listed | `:admin`, `:master` | no suffix, `:admin`, `:master` |

Two differences stand out. The account level has four operations in the reference, while the extension level has three. The account scopes appear only with an `:admin` or `:master` suffix, whereas the extension scopes also appear without one.

Three more endpoints in the group sit outside this table, and all of them are listed as `:admin` or `:master`.

One marks a phone number as blocked for all extensions. It needs `phone:update:inbound_blocked_for_all:admin` or `phone:update:inbound_blocked_for_all:master`.

The other two deal with an account's inbound blocked statistics. Although the endpoints are about the account, their scope names mention extensions. Listing the statistics needs `phone:read:list_extension_inbound_block_rules_stat`, and deleting them needs `phone:delete:extension_inbound_block_rule_stat`. These names look like the extension rule scopes with `_stat` added, but they have no unsuffixed form in the reference.